**What a Beta badge on an MCP tunnel's page means**

When the page for an MCP tunnel in claude.ai carries a **Beta** badge or the label **Beta token**, or when no **Connect tokens** section appears on it, that tunnel is a research preview tunnel. Look for these signs before adding a route and a connector for a new MCP server in Claude Enterprise. If any sign is present, the first step is reading about how to upgrade from research preview.